Ten tool names cover getting information from the Trussi roofing CRM into a Claude chat. Money and marketing topics appear in `trussi_get_collections`, `trussi_get_revenue_trend`, `trussi_get_profit_analysis` and `trussi_get_marketing_channels`. The names `trussi_get_pipeline`, `trussi_get_dashboard` and `trussi_get_leaderboard` refer to the pipeline, dashboard and leaderboard. Projects and activity appear in `trussi_get_project`, `trussi_get_project_worksheets` and `trussi_get_activity`. Together they are the get tools shown in the Claude marketplace listing for the Trussi AI plugin.